Vintage furniture resellers paste auction links into an appraisal helper, and many of those listings have already been taken down. The developer wants a ceiling on page retrievals per question and wonders whether dead links are free.

On the Messages API, Claude's web fetch tool has an optional `max_uses` parameter that caps fetches in a single turn. Leave it out and there is no limit, because none applies by default. Dead links are not free: a failed fetch counts against the cap.

```json
{"type": "web_fetch_20250910", "name": "web_fetch", "max_uses": 10}
```

One exception matters. With Resumable Messages, which are in beta, a turn resumed with a resumption token applies `max_uses` to each request, so the turn as a whole can make more calls than the number set. In Managed Agents, web fetch comes without `max_uses`.